How good an email's content was for the people who actually opened it is measured by dividing unique clicks by unique opens, with a 10-20% benchmark; this is click-to-open rate (CTOR). Dividing unique clicks by delivered emails instead gives click-through rate, 2-5%, a sign of content relevance and call-to-action effectiveness. Subject line and sender effectiveness show up in unique opens over delivered emails, the open rate, at 15-30%. These definitions and ranges come from the performance-report skill in the marketing plugin of Anthropic's knowledge-work-plugins repository.